**Why a repository's looser rule can replace an organization rule**

Suppose a Claude Approvals organization policy asks for two approvers with this rule:

```yaml
  - purpose: "By default, a change takes two people."
    paths: ["org:**", "!org:sandbox/**"]
    verdict: { claude: comments, seats: 2 }
```

A repository then adds its own rule with a `verdict` of `seats: 1` that applies to a file. For that file, Approvals follows the repository's rule and the organization's rule drops out. A stricter repository rule would take over in the same way. The organization's rule above sets no `nested` key, so it gets the default, `overwrite`.